One new hire starts on Monday and one employee left on Friday. Samuel, the sole administrator for a small software firm's help desk, wants to handle both in Zoom with a short script. The Zoom Contact Center API represents each person as a user profile, and the endpoint inventory in the Zoom plugin of Anthropic's knowledge-work-plugins repository gives the calls.

```
GET    /contact_center/users           users
POST   /contact_center/users           createUser
GET    /contact_center/users/{userId}  userGet
PATCH  /contact_center/users/{userId}  userUpdate
DELETE /contact_center/users/{userId}  userDelete
```

POST on `/contact_center/users` creates one profile, which covers the new hire, and GET on that path lists profiles under the operation ID `users`. For the leaver, Samuel sends DELETE to the path containing the user ID, where GET reads and PATCH updates a single profile. The ID matters, because DELETE on `/contact_center/users` without one is the batch delete operation.